**A colleague told me the CDS MCP plugin only looks things up in the CAP docs. Is that right?**

That covers half of it. According to its listing in the Claude marketplace, the CDS MCP plugin searches two things: CDS models and CAP documentation. CAP is short for the SAP Cloud Application Programming Model, and the listing puts the function in one line: "Search CDS models and CAP documentation." Documentation lookup is therefore one of the two stated uses, and searching CDS models is the other. The plugin itself is a Model Context Protocol (MCP) server, offered for AI-assisted development of CAP projects.